A farm equipment dealer's assistant searches only a handful of manufacturer sites, passes along the customer's location and stops after a few lookups. The developer is rebuilding it on Claude Managed Agents and needs to know where each of those controls goes.

In the Claude Messages API, all three live on the `web_search` tool in the request's `tools`: the domain lists, `user_location` and `max_uses`, which caps the number of searches.

Managed Agents keeps two of the three. Domain lists and `user_location` are set on the `web_search` entry of the agent toolset. The cap does not carry over, because Managed Agents offers no `max_uses` for web search, and `citations` and `cache_control` are unavailable there too.

If the limit on lookups is essential to the product, the Messages API is the option that provides `max_uses`.